**On which platforms, and on what date, did Claude's search result content blocks lose their beta label?**

The Claude API and Vertex AI were the two platforms covered on August 8, 2025. Search result content blocks, which give RAG applications natural citations with proper source attribution, came out of beta there that day, and the beta header `search-results-2025-06-09` stopped being required. The beta had run since July 3, 2025. Amazon Bedrock was not part of the August 8 announcement; a later release note, dated November 21, 2025, reported that search result content blocks were available on Amazon Bedrock with no beta header required.